# Annotated response: what a channel's Claude Tag settings tell you

Suppose you send Update Slack Channel, an operation of the Claude Tag API (beta, for Claude Enterprise organizations only, beta header `experimental-claude-tag-2026-10-21`), with a single setting:

```json
{"settings": {"model": "opus"}}
```

For a channel that stored nothing before, the response's `settings` hold these stored values:

```json
{
  "enabled": null,
  "instructions": null,
  "model": "opus",
  "environment_id": null,
  "guest_policy": null,
  "reply_mode": null
}
```

**One key in, six keys out.** All six settings are optional in a request, so sending `model` alone is valid. A response lists the full six no matter how few you sent.

**`"model": "opus"`.** `opus` is a model line; a model ID would also be accepted. Either form must be something your organization can use with Claude Tag, and it can't exceed 128 characters. The value is the default model for new sessions and for sessions already running. Had no level (channel, workspace or the organization's Slack defaults) set a model, the value would be `null` and the product's default model would apply.

**What the line doesn't prove.** The model was checked during this write. Read the channel next month and you get the same stored string even if the model has changed since. `environment_id` works the same way: it is checked when written and returned as stored afterward.

**`"reply_mode": null`.** This setting, **How Claude participates** in claude.ai, is a reply mode object. Here `null` means that the channel stores none, and no broader level fills the gap, because only the channel's own reply mode applies. Sending `null` for it follows rules of its own.

An organization owner sees and edits these same settings at **Organization settings > Claude Tag** in claude.ai.